The Claude Fable 5.1 and Mythos 5.1 System Card gives detailed documentation of Claude Fable 5.1 and Claude Mythos 5.1 in a single document, at https://www.anthropic.com/claude-fable-5-1-mythos-5-1-system-card. A second card does the same job for version 5: the Claude Fable 5 and Mythos 5 System Card, at https://www.anthropic.com/claude-fable-5-mythos-5-system-card, covers Claude Fable 5 and Claude Mythos 5. Each card pairs the Fable and Mythos models that carry the same version number.